# Assembled and the Case for Coordinated Support

Assembled is a support operations platform whose product Assembled Assist is an omnichannel AI agent and copilot that relies on Claude. The platform coordinates human agents in partnership with AI agents. Anthropic's case study of the company names Brooks, Warner Brothers, Robinhood and Stripe among its customers.

The company's outlook traces back to Stripe, where its founders built support systems and met the difficulty of giving personalized, high-quality service at massive scale. Co-founder John Wang recalled: "In the early days of Stripe, Patrick & John [Collison] would have people over to their apartment to do support tickets on rotation." He added that support is often perceived as a cost center, yet "every great company starts with this type of customer obsession."

That background shaped which problems Assembled chose to work on. Wang argued that many new players oversimplify support: "They throw AI agents in the mix and think that will solve everything." Instead of deflecting low-value, low-complexity work, Assembled concentrates on what he called Tier 2+ issues, meaning those that require analysis, actions and empathy. Some of these can be automated end-to-end, he said, and others involve "giving human agents AI superpowers."

Wang pointed out that even the leading AI companies still use human agents for their own support. In his words, "The key insight isn't replacing humans, but transforming how they work." He named three questions that Assembled focuses on: which tasks AI should handle, how to escalate effectively, and where human expertise adds the most value.